`/eval-builder`, a public beta command in Claude Code, suits three situations. Use it when you want to evaluate `/code-review` on your own code and see which past bugs it catches and where its gaps are. Use it when a bug got through review, to find out why `/code-review` missed it and to close the gap with a `REVIEW.md` rule. Use it also when you're changing the root `REVIEW.md`, to confirm that the change helps before you merge it.